A gameplay programmer at a studio that keeps its code in Perforce notices that Claude Code changed a file marked read-only. The file was overwritten with no message, and he never ran `p4 edit` on it. His stopgap is to compare the workspace by hand after every session.

The fix is an environment variable, `CLAUDE_CODE_PERFORCE_MODE`, which arrived in Claude Code 2.1.98 on April 9, 2026. When it is set, the three file-changing tools Edit, Write and NotebookEdit fail on read-only files instead of silently overwriting them, and the failure carries a hint to run `p4 edit`. The behavior applies only when the variable is set, so he sets it in the environment he launches Claude Code from. After that, an attempted change to a read-only file stops with the hint.